Checking how Anthropic's polling of a federation issuer's signing keys is currently going works for active and archived issuers alike, whether one issuer is retrieved or many are listed. A null result typically means one of three things: the issuer uses inline keys and is not polled, the status is temporarily unavailable, or polling has yet to begin. The Anthropic Terraform provider returns this live state as `poll_status` on the `anthropic_federation_issuer` data source.

```hcl
output "jwks_polling_state" {
  value = data.anthropic_federation_issuer.idp.poll_status
}
```